**Do I have to set the `anthropic-user-profile-id` header by hand in the Claude SDKs?**

*Polyglot shop here. Is there a parameter for it?*

There is. Setting `user_profile_id` to the end customer's `uprof_` user profile ID makes the SDK or the `ant` CLI add the header for you. In Python, with `profile_id` holding the stored ID:

```python
client = anthropic.Anthropic()

message = client.messages.create(
    model="claude-opus-5-6",
    max_tokens=1024,
    messages=[{"role": "user", "content": "Hello, Claude"}],
    user_profile_id=profile_id,
)
```

The spelling differs elsewhere:

| Language or tool | Name |
| --- | --- |
| Java | `.userProfileId()` |
| PHP | `userProfileID` |
| C# and Go | `UserProfileID` |
| `ant` CLI | `--user-profile-id` |